The guideline-generation skill of the Brand Voice plugin, a Tribe AI plugin for Claude Cowork, tells Claude to present confidence alongside each section header of generated brand guidelines. The format looks like this:

```markdown
## Voice Attributes (Confidence: High)
[content]

## Tone Matrix (Confidence: Medium)
[content — note: no official social media guidelines found, tone inferred from email patterns]
```

For sections rated Medium or Low, Claude is also told to include a brief note explaining why confidence is limited and what would raise it.